**`startVideo` in the Zoom plugin's Vue 3 Video SDK example**

`startVideo` is the function that turns on and displays the local user's video in the Zoom plugin's Vue 3 component for the Zoom Video SDK. After awaiting `stream.startVideo()`, it reads the current user from `client.getCurrentUserInfo()`, passes that user's `userId` to `attachVideo` with `VideoQuality.Video_360P`, and appends the returned element to the video container.

```typescript
const startVideo = async () => {
  if (!stream.value || !client.value) return;
  await stream.value.startVideo();
  
  const currentUser = client.value.getCurrentUserInfo();
  const element = await stream.value.attachVideo(
    currentUser.userId,
    VideoQuality.Video_360P
  );
  videoContainer.value?.appendChild(element);
};
```